No Claude model drops the reasoning from earlier in the current assistant turn while a tool loop is still running. After a tool result arrives, Claude continues the same response, and it needs the reasoning that led to the call. What remains in the context is the thinking from the turn's previous requests, which the application returns to the Claude API as `thinking` and `redacted_thinking` blocks in their original order. A developer does not need to check model by model for this within-turn behavior.